An application can be refused by the Claude API because the operation it attempted is not permitted for the organization or workspace behind its credential. The place to investigate is the Console, where the organization's access and the workspace settings can be checked. This refusal arrives as status 403 Forbidden with the error type `permission_error`, which is classed as non-retryable and differs from the 401 `authentication_error` used for an invalid or missing API key.